**The browser is already logged in. Can I attach the Claude `sub` to that account?**

*My Sign in with Claude callback sees an active session cookie for one of our accounts. It seems easiest to save the new `sub` on whoever is logged in.*

Don't. A logged-in browser isn't reason enough to store the ID token's `sub`, the claim that identifies the person to your OAuth app, on that account. Your app finds accounts by `sub`, so later sign-ins by that Claude user would lead to whichever account holds it.

The same caution shows up when an account has the token's email address but `email_verified` is absent: the user has to log in to it once, even with a live session. A logged-in user who adds Claude as a login is a special case in the Sign in with Claude beta, and it starts from a form rather than a link.